**`build_lexical_pipeline`: full-text search for a Claude Managed Agent**

`build_lexical_pipeline(query, limit=3)` builds a MongoDB aggregation pipeline around the `$search` stage, which performs BM25 full-text search. It is one of four Python retrieval builders in the Claude Cookbook's MongoDB Atlas example for Claude Managed Agents. The pipeline matches keywords and phrases over text fields, and its value is in catching the exact names, IDs and codes that embeddings blur. The call below runs it on the transactions collection `coll`.

```python
hits = list(
    coll.aggregate(
        build_lexical_pipeline("cash deposit just under the reporting threshold", limit=3)
    )
)
```